A data analyst on his company's Claude Enterprise plan prefers answers that open with a one-line summary. He wonders whether asking for that will change Claude for his coworkers, and whether his boss will read what he wrote. Neither happens if he uses individual user instructions. Claude supports two levels of instructions. Individual user instructions are set by each user, affect only that person's conversations, and can be viewed or edited only by that user. Organization instructions, available on Team and Enterprise plans, are set by Owners and Primary Owners, reach all people in the organization in chat, Claude Cowork, and Claude Code, and are visible and editable only to Owners and above. His summary preference belongs at the individual level, while a rule for the whole company belongs at the organization level.